Three kinds of need point an administrator away from an export file when moving a user to a new device. The user may need live artifacts, or the comments on designs and slide decks, and an export omits both. Their projects and scheduled tasks may rely on many folders, each of which must be re-added after importing. Their Code sessions or Code scheduled tasks on Windows may use a mapped network drive, and an import skips those sessions and tasks. For Claude Desktop on third-party (3P), the answer in each case is to copy the data folders instead.